A municipal theater's ticketing vendor accesses Claude through Microsoft Foundry. Sales summaries currently come back as plain text that an intern pastes into slides, and the developer hopes Claude can produce the presentation directly.

Agent Skills cover this, including Anthropic's pre-built PowerPoint (pptx) Skill for creating presentations. Microsoft Foundry supports Skills through the Messages API with all models, subject to two conditions. Support applies to Hosted on Anthropic deployments only, so the developer first confirms the deployment type. The skill version download endpoint, `GET /v1/skills/{skill_id}/versions/{version}/content`, is also not supported on Foundry. With a Hosted on Anthropic deployment, the request lists the Skill's `type` and `skill_id` in `container.skills` and includes the code execution tool, whose container runs the Skill. Foundry's availability listing for Skills shows the Messages API only.